Even a one-line "hello" fails for a developer adding a furniture-assembly helper to a retailer's app. Claude Fable 5.2 answers with `400 invalid_request_error`, and stepping down to Claude Fable 5.1 and then Claude Fable 5 changes nothing. An admin mentions that the organization is set up for zero data retention (ZDR).

That setting explains all three failures. Claude Fable 5.2 and Claude Fable 5.1 are Covered Models, which require 30-day retention, so ZDR organizations get `400 invalid_request_error` from them. Claude Fable 5 returns the same error to a ZDR organization.

Editing the request will not fix it, because the cause is the organization's retention setting. One exception exists for Claude Fable 5.1: ZDR is permitted if Anthropic expressly authorizes it. Without that, these models need an organization with 30-day retention.